The `message` object in a Claude API stream of Server-Sent Events (SSE) is delivered by the `message_start` event, and it includes an `id` of the form `msg_...` along with `"type":"message"`. The `content_block` object appears next, in `content_block_start`, which opens a block at a given `index`. For a text block it is still empty at that point.

```
event: message_start
data: {"type":"message_start","message":{"id":"msg_...","type":"message",...}}

event: content_block_start
data: {"type":"content_block_start","index":0,"content_block":{"type":"text","text":""}}
```